# Design note: a small tool for workspace rate limits on two platforms

The tool updates workspace rate-limit overrides through the beta Set Workspace Rate Limits endpoint, and it must work against both the Claude API and Claude Platform on AWS.

**Shared part.** The path, `/v1/organizations/workspaces/$WORKSPACE_ID/rate_limits/$RATE_LIMIT_ID`, and the JSON body take the same form on both platforms. The tool asks for two strings: the workspace's ID and the `id` of the organization's rate-limit entry to override.

**Platform-specific part.** Host and authentication differ.

| | Claude API | Claude Platform on AWS |
|---|---|---|
| Host | `https://api.anthropic.com` | `https://aws-external-anthropic.$AWS_REGION.api.aws` |
| Authentication | `Authorization: Bearer $ANTHROPIC_API_KEY` | SigV4 signing |

For AWS, the tool adds these curl options instead of the Bearer header:

```bash
--aws-sigv4 "aws:amz:$AWS_REGION:aws-external-anthropic" \
--user "$AWS_ACCESS_KEY_ID:$AWS_SECRET_ACCESS_KEY" \
-H "x-amz-security-token: $AWS_SESSION_TOKEN" \
-H "anthropic-workspace-id: $ANTHROPIC_AWS_WORKSPACE_ID"
```

**Send only what changes.** Limiter types missing from the `limits` array are left as they are, so the tool transmits just the edited types and never resends a full configuration.

**Warn about values that will not be enforced.** A number above the organization's own limit is stored, and the lower of the workspace and organization values is what applies. The tool compares `value` with `org_limit` in each returned limit and prints a warning when the override is higher.

**Do not verify immediately against live traffic.** An update takes effect within about an hour. The tool reports that window after each successful call and does not treat unchanged behavior in the first minutes as a failure.